# Design note: mapping test questions to MCP Inspector load flags

MCP Inspector load testing calls a tool, or a weighted mix of tools, resources and prompts, over and over and in parallel on a connection that the Inspector already knows how to make. No separate script has to rebuild the transport, headers and OAuth, and the run yields a single latency and error-rate summary. Beyond the basic concurrency, rate and duration settings, the command-line flags fall into groups that either shape the traffic or judge the outcome.

| Testing need | Flags |
| - | - |
| Different arguments across calls | `--load-args-file`, `--load-args-random`, placeholders in argument values |
| A mix of operations (a scenario) | `--load-scenario` |
| Stepped or ramped load | `--load-steps`, `--load-ramp`, `--load-step-by`, `--load-step-duration`, `--load-stop-on-breach` |
| Open-loop traffic | `--load-open-loop` |
| Several sessions | `--load-connections` |
| Session churn | `--load-churn`, `--load-churn-calls` |
| Notification fan-out | `--load-subscribe`, `--load-subscribers`, `--load-subscribe-wait` |
| Limits on errors, latency and throughput | `--load-max-error-rate`, `--load-max-p50`, `--load-max-p95`, `--load-max-p99`, `--load-min-throughput` |
| Comparison with a baseline | `--load-baseline`, `--load-max-regression` |
| A record of every call | `--output` (CLI only) |
| More than one generator process | `--load-workers` (CLI only) |

The last two rows constrain the choice of front end. The Inspector offers load testing in the web client, the CLI and mcpdo, but a test plan that needs every call saved or needs multiple generator processes has to run from the CLI. Each flag that begins with `--load-` is used together with `--load`.